**Skipping the retry wrapper when porting code to Rust for Claude**

A developer moving a script from raw HTTP calls to Rust may plan to carry over a helper that resends a request after a failure. That helper is unnecessary for Claude API calls made through the `anthropic` crate, since resending failed requests is already part of what this beta SDK does. A single call is enough:

```rust
let message = client.messages().create(&params).await?;
```

Here `client` is an `anthropic::Client` and `params` is a `MessageCreateParams`. Any error that does come back can be classified by its `CallError` variant.